The `Got:` label in a Claude Compliance API 403 `permission_error` lists the scopes held by the key sent in `x-api-key`. It follows the words `Missing required scopes.` and is paired with a second label. On a read endpoint that label is `Needed one of:`, a set of alternatives where any single scope suffices. On a delete endpoint it is `Needed:`, the scope the delete requires.

```text
Missing required scopes. Got: ['read:compliance_activities'] Needed one of: ['read:compliance_user_data', 'read:org_audit']
```

Here either `read:compliance_user_data` or `read:org_audit` would be accepted.